**I added a second org design system and nobody sees it. Did the save fail?**

*I figured the change would show up right away in Claude Desktop on 3P, but my colleague's Settings page still has the old list.*

The save may be fine. A change to the organization's list of design systems reaches users only once they restart Claude Desktop, so have your colleague restart the app and check **Settings > Design systems** again.

Should it still be missing, open `main.log` in the app's logs folder and search for the plugin's name. With no line for it at all, check the spelling of the `plugin@marketplace` entry, whether the computer can fetch the repository, and whether Artifacts and Design, Slides, or both are on.